**Timeline of a Zoom RTMS project, from access request to clean shutdown**

The zoom-rtms skill, included in the partner-built Zoom plugin in anthropics/knowledge-work-plugins, covers Zoom Realtime Media Streams (RTMS), a backend service for ingesting live Zoom media over WebSockets. Its guidance can be laid out in the order a developer meets it.

**Before any code.** RTMS access is obtained by posting a request, with the use case, in the Zoom Developer Forum. The Zoom app must have the RTMS feature enabled, and its type depends on the product: a General App for meetings and webinars, a Video SDK App for Video SDK.

**While setting up infrastructure.** The project needs a webhook endpoint for RTMS events and a server to receive the WebSocket streams. Runtime minimums are Python 3.10+ for the Python SDK and Node.js 20.3.0+ for the JavaScript SDK, where 24 LTS is recommended.

**When choosing how to connect.** The recommended path is the SDK, `@zoom/rtms`, which fits most use cases and keeps complexity low by taking care of the WebSocket work. Custom protocols and other languages call for a manual WebSocket implementation, which the skill rates as high in complexity since the whole two-phase protocol must be implemented.

**While the stream runs.** The heartbeat cannot be skipped. A `msg_type` 12 must be answered with `msg_type` 13, or the connection dies.

**At the end.** The March 2026 protocol changes introduced a graceful, client-initiated shutdown. To terminate cleanly, the backend sends `STREAM_CLOSE_REQ` on the signaling socket and waits until `STREAM_CLOSE_RESP` arrives.